A data analyst testing a local browser chat with Claude Code wants to know whether an answer can point back to a particular earlier message and carry a report file along with it. In the fakechat plugin, both are handled by the `reply` tool, which sends a message to the browser UI.

The tool takes `text`, the content of the message, and two optional inputs. `reply_to` holds a message ID, identifying the message being answered. `files` holds an absolute path, with a stated size of 50MB. Because the path is absolute, it spells out the file's full location instead of one relative to the current folder. When a file is attached, the fakechat page shows it as `[filename]` under the text, and that bracketed name is what the analyst looks for below the reply.